**Q: I'm browsing Anthropic's agent-sdk-workshop repo and see a "chief-of-staff" folder. What am I supposed to build there?**

That folder, `02-breakouts/chief-of-staff`, holds the Chief of Staff Agent, one of the breakout exercises in the agent-sdk-workshop repository. You build an agent with three jobs: it manages an executive's calendar, prepares briefings for meetings, and drafts communications. The exercise presents this as the kind of workflow automation that lets one senior person operate at the leverage of three. The work happens on mock data, and you shape the agent by editing `config.py`, where you choose its tools and sub-agents and rewrite its system prompt.